**`server_tool_use` blocks named `advisor`**

A `server_tool_use` block whose `name` is `"advisor"` marks a call from the executor model to the advisor tool, a beta Messages API feature for consulting a higher-intelligence model. Scanning `response.content` for that pair of values reveals whether the call happened. In Python:

```python
advisor_called = advisor_called or any(
    block.type == "server_tool_use" and block.name == "advisor"
    for block in response.content
)
```

Initialize the flag to `False` before the agent loop. The `or` preserves a `True` from any earlier turn, so later responses without an advisor call do not reset it.